An agent definition in Claude Managed Agents keeps MCP server connections apart from toolsets. Connections to MCP servers are listed in their own array, `mcp_servers`. The MCP toolset goes elsewhere, next to the agent toolset and any custom tools, in the array called `tools`. A developer configuring MCP should keep that division in mind, noting that neither array is mandatory on the agent object.